**What file format does a Claude skill use?**

Plain text. A skill, which is a folder of instructions that Claude follows, keeps those instructions in a file named `SKILL.md` inside the skill's named folder. For a skill called day-planner, the path is:

```
day-planner/SKILL.md
```

The file tells the AI, in plain English, how you want the job done. It is written in Markdown, which is ordinary text plus a few symbols. A `#` marks a heading and a `-` marks a list item:

```markdown
# Day planner

- Put anything due today first.
```